The build-mcpb skill, part of the mcp-server-dev plugin, advises testing an MCPB bundle on a machine without the developer's toolchain before shipping it. An MCPB is a local MCP server packaged with its runtime so that it runs without Node, Python or any toolchain installed. The skill's reason is that "works on my machine" failures in MCPB almost always trace to a dependency that wasn't actually bundled.